**Progressive disclosure in the plugin-dev plugin**

Progressive disclosure is the three-level loading system used by each skill in plugin-dev (the Plugin Development Toolkit), Anthropic's plugin for building Claude Code plugins. Level one is metadata, which is always loaded and holds a concise description with strong triggers. Level two is the core SKILL.md file, an essential API reference of roughly 1,500-2,000 words that loads when the skill is triggered. Level three consists of references and examples (detailed guides, patterns and working code), loaded as needed. The plugin's README says the design keeps Claude Code's context focused while providing deep knowledge when needed.